A tutoring platform wants a realistic staging environment for its homework-help agent. The quick approach is to clone the production database, start a second server on the clone, and reuse the production settings, including the bucket that holds uploaded worksheets.

That last shortcut puts the real worksheets at risk. With self-hosted Claude Managed Agents, a server that runs on a copy of your database, such as for staging, can delete your files. The bucket here is the file store, where the Files API (in preview on self-hosted servers) keeps the contents of each file.

The rule is to give only one deployment access to the store. For the tutoring team, production alone gets access to the production bucket, and the staging server is denied it, even though its database began as a copy of production's.